# Case notes: three existing customers add the same connector

A project-tracking product lets people sign in with Claude when they add its connector. The feature is a Beta Service, and its behavior can change during the beta. After saving Claude's authorization request, the product's authorization server applies the first case that fits.

**Tomás is already logged in to the product.** That case is checked first, so the server skips to the permission screen, where he allows Claude to access his account. Treating him as logged out would also have been permitted.

**Mei is logged out and clicks Continue with Claude.** Claude's request carries `idp_hint=claude`, so the server sends its sign-in request immediately; showing an optional Continue with Claude page first was the alternative. The server leaves `offline_access` out of `scope`, since a new sign-in with it can end the product's refresh token for Mei. The product requests `offline_access` when she signs in from the product itself.

On her return, the server finds Claude's request by its own `state`, checks the callback's `iss`, exchanges the code and validates the ID token. It looks for her account by `sub`, then by email address, and an address match can mean she must log in first. Had no account existed, the privacy policy and the product's terms would have come before account creation.

**Dara is logged out and never saw Claude's dialog box.** With no `idp_hint=claude`, she gets the login page, which must keep working for people like her. She originally signed up with Claude and has no password, so she clicks the Claude sign-in button beside the other options, which starts the sign-in request. Someone logging in another way would go to the permission screen. The team also plans for customers like Dara who might lose access to Claude.